**Decision guide: where to look in Claude Desktop for usage, context and file handling**

Claude Desktop v1.24012.0 (2026-07-21) added or updated several places where the app displays information. The right one depends on the question.

**"How much has this Cowork task used, and what are my plan limits?"** Type `/usage` or `/cost` in the task. These commands were added to Cowork tasks in this release. They display an inline card with your plan limits and the session's usage, and nothing is sent to the model.

**"How many tokens have gone to Chat, Cowork and Code?"** On a third-party (3P) custom deployment, open the Usage page in Settings. The release introduced it to show token usage across all three. Choose this page for a view that spans Chat, Cowork and Code, and choose the slash commands for the Cowork session in front of you.

**"Can this gateway model use 1M context?"** On a 3P deployment, look in the model picker. The release added the 1M context option for models discovered through the gateway, on the condition that they report the capability in `/v1/models`. An administrator does not have to create an `inferenceModels` entry for it to appear.

**"Where do my files go if I grant a cloud Cowork task access to a folder?"** Read the folder access prompt before answering it. The release updated that prompt for cloud Cowork tasks to state that files Claude uses leave your device and are processed on Anthropic's servers.